# The MCP SDK Working Group: purpose and structure

The Model Context Protocol (MCP) has official SDKs in several programming languages, and the SDK Working Group (SDK WG) is the MCP working group that looks after them as a set. Its mission is to keep the official SDKs consistent, conformant, and current with the MCP specification. Three activities serve that mission: coordinating the implementation of new protocol versions across languages, governing the SDK Tiering System, and establishing shared design patterns where that is sensible. The intended result is that a developer gets a coherent experience across SDKs while each SDK remains idiomatic to its own language.

Keeping SDKs current is a matter of release coordination. Official SDKs are assigned tiers, and a tier sets the timeline on which protocol features must arrive in an SDK. The group aligns the release plans of Tier-1 SDKs with specification version dates so that those timelines are met.

Consistency comes from cross-SDK design guidance. The group recommends common patterns in five areas: API surface, versioning, deprecation, error handling, and extension packaging. A recommendation is adopted by consensus of the working group, yet it is only advisory to the maintainers of each SDK. The aim is for SDKs to be recognisably similar from one language to the next without giving up the idioms of any of them.

Felix Weinberger of Anthropic (GitHub @felixweinberger) is the group's Lead, with an ongoing term. WG Leads act autonomously on two matters, which are meeting logistics and scheduling, and the prioritization of proposals within the group. Expanding the scope of the SDK Working Group is not theirs to decide, because it requires approval from the MCP Core Maintainers.